**Q: My agent loop only appends the tool's output and Claude's tool request to the history. With thinking enabled on the Claude API, is that enough for the follow-up call?**

It's missing pieces. The request that carries your `tool_result` should contain every block from the first turn plus the `tool_result` itself. In practice that means the tools configuration, the original user message, the thinking block holding Claude's reasoning, the text response, the tool use request, and then the result.

The thinking block is the piece to check in your loop: it has to be returned together with the tool results it corresponds to. All of these blocks count toward the context window on that request, and whatever Claude generates in reply is billed as output tokens.